**Questions a finance partner asks about Claude Models on Google Cloud (Anthropic managed)**

*What are we paying for, and who runs it?*

Claude Models on Google Cloud (Anthropic managed) is the Claude API, operated by Anthropic and reached through a Google Cloud project. Google Cloud is responsible for access and billing.

*Where do I look after the subscription?*

Use Google Cloud Marketplace at https://console.cloud.google.com/marketplace. The team subscribed there, through the listing named **Claude Models on Google Cloud (Anthropic managed)**, and the subscription and its billing are managed in the same place afterward.

*A charge for Claude usage looks wrong to me. Should I write to Anthropic, since Anthropic makes Claude?*

No. Google Cloud Support takes billing questions for this offering, even when the charge comes from calls to a Claude model.

*One of our analysts has a problem with the Google Cloud account and can't get access to the service. Is that the same team?*

Yes. Google Cloud Support covers the Google Cloud account and access as well as billing. Start at https://cloud.google.com/support.

*Is there anything Google Cloud Support doesn't take?*

Matters that concern Claude itself go to Anthropic Support. These include the models, errors returned by the API, and rate limits. The subject of the problem determines the channel: account, access, and billing belong to Google Cloud Support, and Claude belongs to Anthropic Support.

*We have an existing discount. Does it change anything?*

Contact your Anthropic or Google Cloud account representative before you start the account setup steps, because discounts can't be applied to past usage.